The indirect-method cash flow reference format in Anthropic's `financial-statements` skill (finance plugin, knowledge-work-plugins repository) builds operating activities in three steps. It opens with net income (loss), applies seven reconciling adjustments, and then lists changes in seven operating assets and liabilities before reaching net cash from operations:

```
CASH FLOWS FROM OPERATING ACTIVITIES
Net income (loss)
Adjustments to reconcile net income to net cash from operations:
  Depreciation and amortization
  Stock-based compensation
  Amortization of debt issuance costs
  Deferred income taxes
  Loss (gain) on disposal of assets
  Impairment charges
  Other non-cash items
Changes in operating assets and liabilities:
  Accounts receivable
  Inventory
  Prepaid expenses and other assets
  Accounts payable
  Accrued liabilities
  Deferred revenue
  Other liabilities
Net Cash Provided by (Used in) Operating Activities
```